### Turning a cap off temporarily

*Can I drop a budget for a day and put it back? Does it matter whether it's on a deployment or a session?*

It matters. In Claude Managed Agents (beta), a deployment's budget is reversible: clear it with `"budget": null`, then set one again whenever you like. The null is written `budget=None` in Python, `budget: null` in TypeScript, `budget: nil` in Ruby and `--budget null` in the CLI.

A session is stricter. Once you remove a session's budget, trying to add one back fails with a 400 error. The same 400 comes back if you add a budget to a session that was created without one. To keep a session capped while giving it more room, change the budget instead of removing it.